Edits to earlier turns of a conversation return errors by default on Claude Sonnet 5.6. The requirement for Messages API requests is that, when you send thinking blocks back, everything before those blocks stays unchanged; a request that breaks the rule can return a 400 error. For code migrating from Claude Sonnet 5.5, Claude Sonnet 5 or Claude Haiku 5.5, this counts as one of the biggest changes.